**Designing a chat UI on Claude Managed Agents, with a collapsible panel for the agent's reasoning. Can `agent.thinking` events feed it?**

Not with text. Extended thinking is on by default in Managed Agents sessions, so you can get `agent.thinking` events in the session's event stream without switching anything on. Those events are progress signals, however, and they carry no thinking content. A panel that tries to read the reasoning from them would stay empty.

They do suit a status element, such as an indicator that tells the user the agent is thinking. Use the events for that purpose, and leave out any parsing code that expects reasoning text in them.